**I generated fresh brand guidelines earlier in this conversation, but there's also an older saved file in my folder. I assume enforce-voice picks the ones from the conversation?**

Yes. The `/brand-voice:enforce-voice` command in Tribe AI's Brand Voice plugin for Claude Cowork searches in a fixed order and stops as soon as it finds guidelines. Session context comes first, meaning guidelines generated earlier in the same conversation. Only when that turns up nothing does Claude check for the local file `.claude/brand-voice-guidelines.md` inside your working folder, and that second step is skipped altogether if no working folder is set. With guidelines already in the conversation, the search ends at step one and never reaches the saved file.